A senior engineer has spent months on a valve body model and will keep developing it next week. She hesitates to let any automation near the file.

The design-space-explore skill in Anthropic's Claude for Manufacturing plugin never edits the base CAD model in place. The base is the original from which variants are made. Every variant is a new document or a clearly named configuration, and the skill has Claude state what was created and its document reference as each one completes, not only at the end.

The reason matches her worry. The base model is what the engineer keeps working from after the run. An accidental edit to it cannot be recovered by re-running the skill, because the input the next run needs would already be gone.